# Code Review: A Shell Function That Removes a Claude API Workspace Member

A teammate submitted this helper for the Claude API's Delete Workspace Member endpoint, which takes a user out of a workspace:

```bash
remove_member() {
  curl https://api.anthropic.com/v1/organizations/workspaces/$USER_ID/members/$WORKSPACE_ID \
      -X DELETE \
      -H 'Authorization: Bearer $ANTHROPIC_API_KEY'
}
```

**Swapped IDs.** The segment after `workspaces/` must be the workspace's ID, and the segment after `members/` must be the user's ID. The draft has them reversed.

**Quoting of the key.** Single quotes stop the shell from expanding `$ANTHROPIC_API_KEY`, so the literal variable name would be sent as the Bearer token. Double quotes fix this.

**Missing version header.** Leaving out `anthropic-version` is allowed, because this endpoint defines the header as an optional string. The reviewer suggested adding it with the value from Anthropic's example request, `2026-10-21`.

The revised function:

```bash
remove_member() {
  curl https://api.anthropic.com/v1/organizations/workspaces/$WORKSPACE_ID/members/$USER_ID \
      -X DELETE \
      -H 'anthropic-version: 2026-10-21' \
      -H "Authorization: Bearer $ANTHROPIC_API_KEY"
}
```

**Checking the result.** The author asked how a caller recognizes a completed removal. On HTTP 200, the JSON body includes a `type` field for the deleted object type, and for workspace members its value is always `"workspace_member_deleted"`. Callers can compare against that exact string.